**Pairing each action with its outcome**

A veterinary clinic's analytics bot stores everything Claude did while processing appointment data. Its parser assumes that an action's outcome is always the next item in the list, and some rows end up unmatched.

Matching by ID is what the Claude API's code execution tool supports. Every call appears as a `server_tool_use` block whose `id` looks like `srvtoolu_01B3C4D5E6F7G8H9I0J1K2L3`, and the result repeats that value in `tool_use_id`. Results come in two types: `bash_code_execution_tool_result` for shell commands and `text_editor_code_execution_tool_result` for file operations.

The parser should index calls by `id` and attach each result through `tool_use_id`. This also handles an exception: when Claude calls one of the app's own client tools alongside code execution, the call comes back without its result, which arrives in a later response after the app sends its `tool_result` blocks.